Cutting Claude off partway through a spoken reply only takes your own voice: as soon as you start speaking, Claude stops to hear you. Ordinary speech is also all that is expected, so deliberate slowness and forced gaps between phrases are unnecessary. A complex request with multiple parts can go better when it is broken into separate questions. These three habits apply to Claude's voice mode, the two-way spoken conversation feature on mobile, desktop, and the web.